**`.rateLimited` popped up mid-conversation. Options besides an error alert?**

Three responses are common. In Claude for Foundation Models (Swift, beta, OS 27 betas), `LanguageModelError.rateLimited` covers both a rate limit (HTTP 429) and an overload (HTTP 529). After catching it, you can answer that one turn with `SystemLanguageModel`, Apple's on-device model; queue the request for later; or show the user a way to retry.

```swift
do {
  let response = try await session.respond(to: prompt)
  print(response.content)
} catch let error as LanguageModelError {
  // On .rateLimited: fall back, queue, or offer a retry.
} catch {
  // Other errors.
}
```

Fallback is practical because both models use the same `LanguageModelSession` API, though the on-device model is sized for lightweight tasks.